HIPAA readiness on Claude Models on Google Cloud (Anthropic managed) requires an organization that has no zero data retention (ZDR) arrangement. When your existing organization does have ZDR, set up a separate Anthropic organization in another Google Cloud project and enable HIPAA readiness there. Active negotiated pricing with Anthropic is required for that second organization too.